`input_type="query"` and `input_type="document"` label the two sides of a retrieval task for Voyage AI embedding models: the search query and the texts being searched. Every retrieval use case, retrieval-augmented generation (RAG) included, should set one of them. Do not omit the argument or pass `input_type=None`. The label can produce better dense vector representations, which can raise retrieval quality. With the `voyageai` Python package:

```python
import voyageai

vo = voyageai.Client()

documents = ["Rivers provide water, irrigation, and habitat for aquatic species."]
doc_embds = vo.embed(documents, model="voyage-4", input_type="document").embeddings
query_embd = vo.embed(["What do rivers provide?"], model="voyage-4", input_type="query").embeddings[0]
```